A 400 response from a memory store request in Claude Managed Agents can come from sending two beta headers together. Calls that operate on memory stores (the public beta feature for cross-session text documents) take `agent-memory-2026-07-22`, and adding the Managed Agents header on top makes them fail. The dividing line is the kind of call. Attaching a store is done on a session, which makes it a session call, and session calls continue to use `managed-agents-2026-04-01`.